This one-line command reports the installed release of `anthropic`, the Python SDK for the Claude API:

```bash
python -c "import anthropic; print(anthropic.__version__)"
```

It imports the package from the current environment and prints its version. The result describes what is installed, which is separate from the requirement declared in a manifest like `pyproject.toml`. Before a 0.x to 1.x upgrade, read the declared requirement and, when a project environment is available, this value too.